# How to prepare SSH hosts for Claude Desktop v18.19841.1

Claude Desktop's Code sessions can run Claude Code on a remote SSH host. The v18.19841.1 release of 2026-12-01 changed several things that administrators of those hosts had to handle.

**1. Identify the release.** Version numbering changed, and the first number moved to 18. The release bundled Claude Code 2.1.334. Some computers received 18.19841.0 first, with Claude Code 2.1.332, and the same notes covered that build. A computer updating from 6.28899.6 or earlier also picked up the changes from 7.37095.0, so read those notes as well.

**2. Stage Claude Code 2.1.334.** SSH hosts needed this version. Administrators who install Claude Code on hosts themselves, or serve it from their own mirror, had to add 2.1.334 before computers updated. Until it was in place, updated computers might not start or reach SSH sessions on those hosts.

**3. Check what your launcher does on exit.** Some organizations run SSH sessions behind their own launcher, which stays running. With this release, once Claude Code was running, an exit code of 137 from that launcher counted as a kill of Claude Code. The app then usually restarted Claude Code and continued the turn. Make sure the launcher never exits with 137 for any other reason.

**4. Widen telemetry matches.** When no service name is set, which is often the case on SSH hosts and in WSL, the OpenTelemetry `service.name` changed from `claude-code` to `claude-code-desktop`. Update every dashboard, alert and filter that matches `claude-code` so that it matches `claude-code-desktop` too.